**Is there a limit on how much one turn can add before Claude API automatic caching stops finding what it cached last time?**

There is: the 20-block lookback window. If a single turn appends more than 20 positions, the lookback can miss the previous cache entry, and automatic caching (the top-level `cache_control` field) loses that read point. Turns of that size call for explicit `cache_control` breakpoints.

Count positions, which are not the same as raw blocks. A consecutive run of `tool_use` blocks collapses to one position, and a run of `tool_result` blocks does too. Twelve `tool_use` blocks in a row followed by twelve `tool_result` blocks therefore add two positions, while tool blocks broken up by other content form separate runs that each count.